The Poisson arrivals approximation estimates Claude prompt cache hit rate when nothing but aggregate request volume is known. The formula is:

```
hit rate ~ 1 - e^(-lambda·TTL)
```

Here lambda is requests per second and TTL is the cache entry's time to live. It is the fallback for an application that has neither usage logs nor request timestamps. The result is an approximation, though it is a better one than comparing the average gap between requests with the TTL.